When a Model Context Protocol (MCP) server provides prompt templates and can also notify clients that its list of prompts has changed, it states both things in `ServerCapabilities`, its declaration of supported features in protocol version 2026-07-28. The declaration uses the `prompts` key with the `listChanged` flag set to `true`:

```json
{ "prompts": { "listChanged": true } }
```

A server that simply offers templates, at the baseline level, writes `{ "prompts": {} }` instead.